To tell a self-hosted Claude Managed Agents server on Kubernetes where PostgreSQL is, you write a connection string such as `host=10.20.0.5 port=5432 user=cma_server dbname=cma_server sslmode=require require_auth=scram-sha-256`. The `require_auth` part belongs there only when the database stores passwords as SCRAM. That string is the value of `database.url` in the `cma-server` chart's values file. The same file points `image.registry` at the registry holding your images, declares an entry under `environments` with `name: default` and `namespace: cma`, and, for a new install, sets `earlierNames` to `false`.